**When the client simply runs a custom tool and reports the result**

Running the tool and then sending `user.custom_tool_result` is what a client does for a custom tool call that the server has permitted. This applies to tools declared under `tools.custom` on `anthropic_beta_bedrock_agent`, which is how the Anthropic Terraform provider models a Managed Agents agent on Amazon Bedrock. The server checks the tool's `permission_policy` per call, and this path is the one taken when its decision is allow.